**Getting the same answer more quickly**

Sometimes a developer using the Claude API is happy with what Claude writes and only wants it to arrive earlier. Changing the thinking settings, which govern Claude's reasoning ahead of the answer and how much of it is shown, is not the tool for that goal. To have the same response written in less time, choose fast mode.